To remember how her Claude-powered knitting-pattern explainer scored before any tuning, a solo developer wrote the number on a sticky note. The note is now gone.

The repository history is a better place for it. When an eval from the claude-api skill's `/claude-api build-eval` command is committed, three actions are involved: the files are staged, the `.gitignore` lines are written, and the commit is made with a message that names both the flow and the baseline score. The flow is the name in `.claude/hillclimb/<flow>/`, and the baseline score comes from the full run made before any change to the app. The ignore lines for the recommended commit are:

```
**/traces/
report.html
state.json
trajectory/
```

For a flow called `pattern-help`, her message might read "Add pattern-help eval, baseline 0.74". The score is her own measurement, and it now stays next to the eval that produced it.